# Questions and answers: a school trainer looks through Claude Academy's AI Fluency collection

**I train pK-12 staff. Is there a course aimed at that role?**
Yes. Claude Academy offers "AI Fluency for pK-12 Train the Trainer", a course of 4 lessons. It is one of two courses for people who teach or facilitate AI fluency.

**What is the other course?**
"Teaching AI Fluency". It is the longer of the two, with 7 lessons and 1 quiz.

**Colleagues ask what the AI is doing when it seems to think. Is there something to show them?**
The AI Fluency collection has a video for that, "What happens when you talk to AI?". It starts from the moment after a message is sent, when the AI appears to be "thinking", and explains what is happening under the hood.

**They also ask whether the answers are reliable. What covers that?**
"Can you trust what AI tells you?" addresses the case of a reply that sounds confident, is well organized, and may even carry citations.

**What about people who type in private matters?**
"What does AI know about me?" deals with things people would not broadcast, such as medical questions, money worries, and emails they are nervous to send, and considers what the AI actually knows when it is given such details.

**Someone asked how Claude usage is counted. What is the short answer?**
It is counted in tokens. Tokens are the unit of measurement for a usage bill and also for the point at which a rate limit kicks in. "Tokens: why some inputs cost more than others" is the item to recommend. Its subjects are what a token is, how to predict the number a piece of text will use, and how tokens encode meaning.